**Where do I turn Skills on in Claude?**

*New here. How do I switch on Skills in the desktop app?*

Skills are the task-specific instruction folders that Claude loads, and the steps are the same on the web and in the Claude desktop app:

1. Click your name in the lower left corner and go to Settings > Capabilities.
2. Confirm that Code execution and file creation is toggled on. On Team and Enterprise plans this toggle is not shown, because an organization Owner manages it in Organization settings, so move straight to step 3.
3. In the left sidebar, open Customize > Skills.
4. Click the skill you want. The switch at the top of its page turns it on or off.